**Q: I figured memory version history was permanent, so I never backed it up. Was that a mistake?**

It isn't permanent. In Claude Managed Agents memory stores (beta), past memory versions (the snapshots recorded on each change to a memory) might be deleted after 30 days. The recent versions of a live memory are always kept, but for anything more you should export versions through the API. Listing gives you the versions, and retrieving one adds its full `content`. In Python, for a memory store `store`:

```python
versions = client.beta.memory_stores.memory_versions.list(store.id)
for v in versions:
    full = client.beta.memory_stores.memory_versions.retrieve(
        v.id,
        memory_store_id=store.id,
    )
    print(full.id, full.content)
```

Replace the `print` with a write to your own storage, and run the export before versions reach 30 days of age.